`googleAuth` in TypeScript, `credentials` in Python, and `google_credentials` in Ruby all name the same client-creation option for Claude Models on Google Cloud (Anthropic managed): it takes a Google credentials object for the SDK client to authenticate with. C# uses `GoogleCloudClientOptions.GoogleCredential`, Java `.googleCredentials()`, PHP `googleCredentials`, and Rust `.auth(credentials)`. The Go SDK has no such option.

```python
from anthropic import AnthropicGoogleCloud

# creds is a Google credentials object
client = AnthropicGoogleCloud(credentials=creds)
```